**Agent Skills on Microsoft Foundry: supported?**

*Our Claude deployment is on Foundry. Can we use Skills, and with which models?*

Yes, under one condition: the deployment must be a Hosted on Anthropic deployment. On those, Agent Skills (reusable packages of instructions and optional scripts for Claude) are available through the Messages API for all models. Confirm your deployment type first, because Foundry support is limited to that kind. The Messages API setup is to list each Skill's `type` and `skill_id` in `container.skills` and include the code execution tool, whose container runs the Skills. One endpoint is missing on Foundry: the skill version download, `GET /v1/skills/{skill_id}/versions/{version}/content`, is not supported.